One controllable editorial variable sits at the center of the experiments that a skill in the Social Posts Skills - Automations.app plugin designs for organic social content. Each design is meant to be practical, and it also includes an outcome contract and honest interpretation limits. In the plugin's Claude marketplace listing, this Agent Skill appears as social-editorial-experiment.